A code reviewer is staring at a suspicious change that went live just before a slowdown and wants a short list of mistakes to look for. The `incident-triage-runbook` skill in Anthropic's "Ship Your First Managed Agent" workshop (repository anthropics/cwc-workshops) gives its agent such a list for the workshop's fictional e-commerce stack. Under the heading "Things that have burned us", it names five code changes, in rough order of how often they have caused incidents:

1. a per-row query where there used to be a batch
2. a cache decorator removed "temporarily"
3. a new query with no index
4. a blocking call in an async handler
5. a retry loop with no backoff

The agent uses this list at step 3 of triage: once a deploy's timestamp lines up with the metric change, it reads the diff and checks for these patterns before grepping the log.